**A code-review bot that always reads the diff first**

*Question:* Every run of my Claude API review bot opens with `get_diff` and then `get_style_guide`. Could I skip the asking, and what might get worse?

*Answer:* You can prefetch: since those opening tool calls are predictable, run them in your application before the first model call and include their results in the first user turn. Two side effects deserve attention. The prefetched content adds input tokens to the calls that remain. The first call may also think before it emits any output, now that it has the material in hand. Measure the typical wait and the slow tail (the slowest runs), and if a person is watching for the review to begin, measure time to first visible output too.